A sales manager at a medical device company spends her mornings switching between a chat window with her AI assistant and the tool where her team's outreach campaigns live. She would rather handle the campaigns from the assistant itself. The Claude marketplace lists a plugin called XO Medtech for this purpose. Its listing says it lets people work their XO Medtech campaigns from their AI assistant, and it names five kinds of work: planning outreach, drafting messages in the user's own voice, running the daily to-do list, sending approved contacts to the user's CRM, and checking campaign health. She opens the XO Medtech page in the marketplace and uses its "Add to Claude" button, so that those five jobs can start from a conversation.